**Which OCSF class for `org_security_control_attestation_updated`?**

Use Entity Management. When this Compliance API Security posture activity is converted to the Open Cybersecurity Schema Framework (OCSF) 1.6.0, two constants place it in the schema:

```json
{
  "class_uid": 3004,
  "category_uid": 3
}
```

The `class_uid` of `3004` denotes Entity Management, and the `category_uid` of `3` denotes Identity & Access Management. Events in this class describe an operation performed on a managed entity. For this activity type, the entity is the organization's attestation for a security control, meaning a person's statement about that control. Both numbers stay fixed whichever `action` the activity reports.